Separating old versions from new ones after an unclear failure takes a marker from before the upload. In Claude Platform's Plugins API, a release script gets that marker by noting the plugin's current `latest_version_id` and only then calling Create a version. Later, anything in the version list that is newer than the noted ID appeared after the baseline was taken. A script that skipped this step has to fall back on time and look at versions created since its first attempt.